# Sample access ticket: credentials for Claude Platform on AWS

**From:** search team. **To:** cloud platform team.

**Background.** We are retiring our Amazon Bedrock integrations in favor of Claude Platform on AWS, where Anthropic operates the Claude API and AWS provides authentication and IAM access control. One service signs with SigV4 (AWS request signing). One internal tool authenticates with an Amazon Bedrock API key.

**Request 1: sign-up.** Bedrock required no Anthropic organization. This platform creates a new one at sign-up. The Anthropic organization that our research group already has cannot be converted, so please plan for a separate one.

**Request 2: IAM policy for the signing service.** SigV4 continues to work, under a different signing context. Our present policies use the `bedrock-mantle` namespace (for `bedrock-mantle.{region}.api.aws`) and the `bedrock` namespace (for `bedrock-runtime.{region}.amazonaws.com`). The new service name and action namespace is `aws-external-anthropic`. The policy must also include two STS actions.

**Request 3: a key for the internal tool.** Its Bedrock API key has to be replaced by a new Claude Platform on AWS API key. Please also grant the IAM permissions needed to use that key.

**Request 4: traffic destination.** Calls will go to `aws-external-anthropic.{region}.api.aws`, on Claude API paths of the form `/v1/{endpoint}`. The platform is available in all AWS commercial regions, so the Amazon Bedrock regions list no longer governs our choice of region.

**On our side.** We will add the `anthropic-workspace-id` header, which inference and resource requests require and which neither Bedrock integration uses.